Priya is building a service that transcribes her company's weekly Zoom sales calls, and she wants one object that keeps track of her live connections and recovers when they drop partway through a meeting. The RTMS bot example in the Zoom plugin (`partner-built/zoom-plugin` in Anthropic's knowledge-work-plugins GitHub repository) has a JavaScript class for this, `ResilientRTMSConnection`. RTMS stands for Real-Time Media Streams, and an RTMS bot uses two WebSockets: a signaling socket for the handshake and a media socket for the streams. The class stores both, along with a counter of reconnection attempts that begins at 0:

```javascript
class ResilientRTMSConnection {
    constructor(rtmsInfo, config) {
        this.rtmsInfo = rtmsInfo;
        this.config = config;
        this.reconnectionAttempt = 0;
        this.signalingWs = null;
        this.mediaWs = null;
    }
}
```

Priya passes in `rtmsInfo`, which carries the signaling URL, media URL and session key, and `config`, which carries the reconnection settings.